When Claude for PowerPoint builds slides in parallel through `delegate_slides`, which needs a Claude account sign-in, the add-in refuses a slide worker's call that targets a different slide or uses a tool outside that worker's set. In OpenTelemetry data sent to a custom collector, the first refusal is marked `blocked` and the second `unknown_tool`, both in `tool.error_type` on the call's `agent.tool_execution` span. A long duration on such a span can include time spent waiting behind that worker's prior edits and checks of the slide, and no `tool_run` event is attached. Successful calls store the received text, minus pictures, in `tool.output`.